**My rename of an External Storage failed. Which errors are specific to that call, and where do I read the code?**

Read `error.details.error_code` in the response body. The Claude API's beta Update External Storage endpoint, `POST /v1/organizations/external_storage/{external_storage_id}`, has two codes of its own that can appear there:

- `invalid_storage_arn` comes with HTTP status 400.
- `sandbox_egress_restricted` comes with HTTP status 403.

Those two aren't the only ways the call can fail. Like any method in the Claude API, it can also return the general HTTP errors, so your error handling should cover those as well as the two endpoint-specific codes.